**Prerequisites and guided setup for the Sentry triage quickstart**

The Sentry triage quickstart in `anthropics/claude-quickstarts` needs `uv`, the `ant` CLI 2.0+, `jq` and Claude Code. Sign-in happens once, and the `ant` CLI and the SDK share the login:

```bash
ant auth login
```

Alternatively, `.env` can hold only `ANTHROPIC_API_KEY`. The quickstart's skill.md instructs Claude to list the organizations and projects that the user can access with the Sentry plugin's MCP tools, asking the user to run `/mcp` and sign in if the plugin's `sentry` server is unauthenticated. Claude is told to let the user choose the target, not to infer a production project, and to ask before leaving the cron deployment active.